**Per-message effort on Opus 5.5: a measured result**

Per-message effort, a Claude API beta that changes effort inside a conversation through a system message, was timed in the Claude Cookbook's latency optimization test published November 2, 2026. Opus 5.5 decided four claims in one conversation, and only the fourth was hard. At high effort throughout, the total was 17.3s. With low effort on the first three claims and a message raising effort to high for the fourth, it was 13.0s. The three routine claims took 3.3 seconds less, and both setups got 20/20 decisions right.